After twenty minutes going through a borrower's ratios in Claude Cowork, an analyst opens his workbook, types "fix the covenant issue we discussed" in the Claude sidebar, and finds that it has no record of that discussion.

This is expected: Claude for Excel starts its own conversation and does not inherit the earlier one. The fix is to carry the findings over by hand. Before leaving the first conversation, he asks Claude for a one-paragraph brief with the cell references and the policy exceptions. Then, with the spread open, he pastes it into the Claude for Excel sidebar, for example:

```
FY25 spread done. FCCR at 1.18x fails 1.20x — driver is the equipment lease. Walk me through FCCR!D14
```

FCCR here is fixed charge coverage. The pasted brief gives Claude for Excel what it needs to continue.